**Short-answer practice with model answers: CMEK coverage on Claude Platform**

In these questions, CMEK means customer-managed encryption keys, which let an organization encrypt Claude Platform data with its own key.

**1. A developer in a CMEK organization sets `strict: true` on a tool and selects a Claude Mythos model. What is wrong?**
Structured outputs, including `strict: true` on tools, are turned off for Claude Mythos and Claude Fable models in CMEK organizations. With another model, the data that structured outputs store at rest is encrypted with the customer's key.

**2. Name the beta tools whose stored data the customer's key encrypts.**
The MCP connector, the advisor tool, and context management. At-rest data from bash, text editor, code execution, web fetch, web search, browser use, computer use, and structured outputs is covered as well, along with MCP and tool configuration and at-rest Batch API and Skills API data.

**3. Does a research preview label rule out coverage?**
No. Dreams in Claude Managed Agents (beta) are a research preview and are encrypted with the customer's key, as are memory stores (beta) with their memories and memory versions.

**4. What should a team assume about a beta feature that the Claude Platform CMEK coverage documentation never names?**
It might not be covered. The list of features that CMEK turns off or changes is also not exhaustive, and the team should review it before setting up CMEK.

**5. Whose key encrypts cache?**
Anthropic's. Cache is an example of the category made up of data that isn't at rest and data with a time to live (TTL) shorter than 24 hours.